`"jwks": {"type": "discovery"}` is the setting that puts an Anthropic federation issuer in discovery mode, and it is the right choice for GitHub Actions under Workload Identity Federation. JWKS stands for JSON Web Key Set. GitHub publishes both its JWKS and its OIDC discovery document publicly, which is why this mode fits. After a key rotation at GitHub, Anthropic refreshes the keys automatically.

```json
{
  "name": "github-actions",
  "issuer_url": "https://token.actions.githubusercontent.com",
  "jwks": { "type": "discovery" }
}
```